A product engineer at a small subscription-box company ships most features behind switches and runs tests on the checkout page through GrowthBook. She wants help from Claude that covers this whole line of work, from switching features on to measuring results. The Claude plugin marketplace lists a plugin for this, named GrowthBook Skills. Its listing describes it as "Domain skills for the full GrowthBook feature flag, experimentation, and product analytics lifecycle." A feature flag is a switch that turns a piece of functionality on or off for chosen users, and experimentation here means A/B tests that compare variants. The plugin suits her because it spans all three areas: flags, experiments and product analytics. After installing it, she starts with `/growthbook:gb-setup` to configure her GrowthBook API credentials and then uses the flag and experiment commands.